Fax is the only one of six Zoom Phone endpoint groups (Dial by Name Directory, Emergency Addresses, Emergency Service Locations, External Contacts, Fax and Firmware Update Rules) to list granular OAuth scopes lacking an `:admin` or `:master` suffix. In the Zoom plugin's reference in anthropics/knowledge-work-plugins, four endpoints do so: Get extension's fax logs, Download fax file, Send fax and Upload fax file. The last two share one scope, so three unsuffixed names appear:

```
phone:read:list_fax_log
phone:read:fax_log
phone:write:send_fax
```